**Q: I work on checkpoint antibodies and I'm curious: which known PD-L1 binders did the Binder Gauntlet screen fail to pick up?**

Three of them scored like non-binders in the back-test published with Binder Gauntlet in Anthropic's life-sciences repository. On the mean ipSAE interface confidence of ESMFold2 fast, ESMFold2 full and Protenix, the single-domain antibody KN035 scored 0.10, atezolizumab's Fv scored 0.05 and 0.07, and durvalumab's Fv scored 0.08 and 0.01. An Fv is an antibody's variable region; each was built as a single chain in two orientations, heavy–linker–light and light–linker–heavy, hence two values. The misses are the Fvs of two marketed anti-PD-L1 antibodies and the binding domain of a third, envafolimab, which is approved in China.